**Q: Min and max lifetime for a Claude Files API upload in C#? And what unit?**

The unit is whole seconds, passed as `ExpiresInSeconds` on `FileUploadParams`. The shortest allowed value is 3,600, which is 1 hour, and the longest is 7,776,000, which is 90 days. A value such as 86400 sits inside those bounds:

```csharp
FileMetadata temporary = await client.Files.Upload(new FileUploadParams
{
    File = new BinaryContent
    {
        Stream = File.OpenRead("doc.pdf"),
        FileName = "doc.pdf",
        ContentType = new("application/pdf"),
    },
    ExpiresInSeconds = 86400,
});
```

Counting starts at the upload, and the number can't be altered once the file is stored. A message that references the file after it expires fails. The call above uses `client.Files` on an `AnthropicClient`, which needs Anthropic C# SDK 12.41.0 or later and no beta header.